**When an MCP server's metadata cannot be found anywhere**

Suppose an MCP server answers 401 with no `resource_metadata` in its `WWW-Authenticate` header, and both well-known requests come back empty: first the sub-path form, then the root `/.well-known/oauth-protected-resource`. The client now has no discovered authorization server URL, and the example flow in the 2026-07-28 Model Context Protocol (MCP) specification shows no further address to probe. Two options remain for the client, which are to abort or to use pre-configured values.